**Can I log the last `estimated_tokens` value as the thinking cost of a request?**

*I keep the final number from the stream and put it in our cost dashboard.*

That number is wrong for two reasons. In the Claude API's beta token estimate (the `thinking-token-count-2026-05-13` beta header), each `estimated_tokens` value on a `thinking_delta` event covers only the approximate reasoning tokens since the last estimate. It's an increment, so a running total means adding the values. An event with no estimate has `null`, which you skip. In Python, on parsed event JSON:

```python
def add_estimate(total, event):
    delta = event.get("delta", {})
    if delta.get("type") == "thinking_delta":
        total += delta.get("estimated_tokens") or 0
    return total
```

Even the sum is approximate and suits a progress display. For the cost dashboard, read billed tokens from `usage`.